**The full `create_calendar_event` schema for Claude tool use**

`create_calendar_event`, from the Claude Platform tutorial "Build a tool-using agent," shows that a tool's `input_schema` (the JSON Schema for its arguments) may hold nested objects, arrays and optional fields. `title`, `start` and `end` are required, while `attendees` and `recurrence` are optional.

```python
"input_schema": {
    "type": "object",
    "properties": {
        "title": {"type": "string"},
        "start": {"type": "string", "format": "date-time"},
        "end": {"type": "string", "format": "date-time"},
        "attendees": {
            "type": "array",
            "items": {"type": "string", "format": "email"},
        },
        "recurrence": {
            "type": "object",
            "properties": {
                "frequency": {"enum": ["daily", "weekly", "monthly"]},
                "count": {"type": "integer", "minimum": 1},
            },
        },
    },
    "required": ["title", "start", "end"],
}
```